**What exactly is a Claude plugin? I keep seeing the word and can't tell if it's an app, a file, or a server.**

A Claude plugin is a folder. It packages skills, MCP connectors, commands, and agents so that people add them together instead of one at a time. Any combination works, so a plugin could contain just skills, or a skill paired with a connector.

The folder is identified by a manifest, a JSON file at `.claude-plugin/plugin.json`. The component directories sit beside it:

```
expense-reports/
  .claude-plugin/
    plugin.json
  skills/
  commands/
```

A remote MCP server isn't inside the folder. The plugin points to it by URL. Also note that the Claude apps differ in which components they load, so agents, for instance, work in only some of them.